**Q: Clock-in but no clock-out on a timesheet. What is Claude supposed to report?**

Under the payroll-prep skill in Anthropic's Small Business plugin, Claude is told to do three things: report the hours for that shift as unknown, leave the shift out of the employee's gross pay entirely, and ask the owner what the person actually worked. The skill's model wording is:

```
Marcus, Thursday 3/12: clocked in 6:40 AM, no clock-out.
Hours unknown — his gross below excludes that shift entirely.
What did he actually work?
```

The message states openly that the gross figure excludes the shift. The skill prefers this to an estimated end time because an estimate yields a normal-looking paycheck that nobody checks.